**Giving a friend a free week of Claude Code**

Claude Code has a built-in way to let friends use the product free for one week. You reach it from within a session through the `/passes` command. Eligibility is tied to your account, and Claude Code shows the command only to accounts that qualify. Typing `/` displays the commands available to you, which is a quick way to see whether `/passes` is among them.